Every Friday, release coordinator Lucía runs a shell loop that calls Claude Code repeatedly and asks it to add missing changelog entries, then she checks by hand whether it got them all. She wants one command that runs until the file is complete.

Claude Code's `/goal` command replaces her loop. It sets a completion condition, and Claude keeps taking turns until a model judges the condition met. With the `-p` flag, the goal's whole loop runs in one non-interactive invocation. Adding auto mode, the permission mode that removes per-tool prompts, lets Claude edit files:

```bash
claude -p "/goal CHANGELOG.md has an entry for every PR merged this week" --permission-mode auto
```

If Lucía needs to stop the non-interactive goal before it resolves, she interrupts the process with Ctrl+C.